A startup advisor has three clients asking the same question: how do they get noticed by organizations that use Claude? One builds an integration, one sells an AI agent that runs on Claude, and one is a consultancy.

All three can be listed in the Claude Marketplace, which Anthropic announced on September 23, 2026. It is open to companies that build tools, products or services for Claude customers, and each company picks the path that fits what it offers.

The integration builder creates a connector or plugin using the Model Context Protocol (MCP) and Agent Skills. The agent seller applies to list its Claude-powered agent or product, after which teams can buy it with a portion of their committed Anthropic spend. The consultancy joins the Claude Partner Network, the path for consulting and systems integration firms, and so appears in the marketplace.